An open-source maintainer, working in Python, wants a helper that can use GitHub's tools alongside the standard built-in ones, and she'd like to set it up in one call.

Claude Managed Agents (beta) does this through its MCP connector, which attaches Model Context Protocol (MCP) servers to an agent. With the Python SDK:

```python
agent = client.beta.agents.create(
    name="GitHub Assistant",
    model="claude-opus-5-6",
    mcp_servers=[
        {
            "type": "url",
            "name": "github",
            "url": "https://api.githubcopilot.com/mcp/",
        },
    ],
    tools=[
        {"type": "agent_toolset_20260401"},
        {"type": "mcp_toolset", "mcp_server_name": "github"},
    ],
)
```

The `mcp_servers` entry says where the server is. In `tools`, `agent_toolset_20260401` is the built-in agent toolset, and `mcp_toolset` covers the server's tools, tied to it by the name `github`. The call contains no token, because credentials arrive at session creation through a vault. On Amazon Bedrock, AgentCore Gateways replace server URLs.